**Do I attach memory differently when my agent runs on my own machines?**

*I'm moving Claude Managed Agents sessions from a cloud environment to a self-hosted one. Is there a separate way to hook up memory stores, and how many can one session have?*

Nothing changes in how you attach them. In Claude Managed Agents (beta on the Claude API), a session on a self-hosted environment takes memory stores the same way a cloud session does: you name them in the `resources` field of the request that creates the session. The C# and Go SDKs spell that field `Resources`. A single session can have up to 8 memory stores attached, so plan for no more than 8 entries of that kind.